**Q: MCP tunnel proxy on Claude Platform: what stops SSRF? Which setting?**

The setting is `upstream.allowed_ips`. It is the tunnel proxy's primary defense against SSRF (server-side request forgery, where a server is tricked into sending requests to destinations that it shouldn't contact).

For MCP tunnels on Claude Platform, which are in research preview, restrict `upstream.allowed_ips` to the smallest CIDR ranges that still cover your MCP servers. CIDR is the notation for IP address ranges. If your servers occupy only a few addresses, list tight ranges around those addresses rather than a broad block that spans much more of your network. Since this is the proxy's main SSRF control, a range wider than your MCP servers need weakens it.